One of Mei's five report-building guides never loads for her customers, while the other four work. She lists the folder and finds a `templates.zip` and a stray `.DS_Store`.

Mei serves these guides to Claude Code as MCP skills, which are skills delivered by a Model Context Protocol (MCP) server. Her server is a third-party Directory connector that customers add on claude.ai, so Anthropic scans its skills. A scanned skill doesn't load if it contains a `.zip` archive or a system file such as `.DS_Store`. She unpacks the templates into ordinary files and deletes the system file.

While cleaning up, she also looks for compiled code, minified code, and any archive the scan can't open. A skill with any of those can fail the scan, and a version that fails the scan is blocked.